Mid-conversation tool changes are a beta feature on the Claude API, Claude Platform on AWS, Vertex AI, Microsoft Foundry and Amazon Bedrock, though not through Bedrock's InvokeModel API according to the docs. Beta `mid-conversation-tool-changes-2026-07-01` enables changes by reference. Beta `inline-tools-2026-09-15` enables changes by value or by reference on the Claude API, Claude Platform on AWS, Claude Models on Google Cloud (Anthropic managed) and Microsoft Foundry. Model support matches mid-conversation system messages: Claude Opus 4.8, 5, 5.5 and 5.6, Fable 5, 5.1 and 5.2, Mythos 5, 5.1 and 5.2, Sonnet 5.5 and 5.6, and Haiku 5.5, but not Sonnet 5.